Beekeepers log hive inspections in a small Go app, and its author wants Claude to turn those logs into seasonal advice. Seeing that the request's model field has its own named type, he starts hunting for a constructor that converts a name into that type.

No constructor is needed. In the Claude API Go SDK, `anthropic.Model` is an alias for `string`, meaning the two names refer to the same type. A model is therefore selected by writing its id as an ordinary quoted literal. For Claude Opus 5.6, the recommended default, the id is `"claude-opus-5-6"`:

```go
params := anthropic.MessageNewParams{
    Model:     "claude-opus-5-6",
    MaxTokens: 16000,
    Messages: []anthropic.MessageParam{
        anthropic.NewUserMessage(anthropic.NewTextBlock("Two hives had few eggs in May. What should I check?")),
    },
}
```

The literal compiles as written, with no wrapper or cast around it.